Jonas has hidden his hotel chain's large API behind a catalog of actions. A request like "move a guest to another room" has to lead to the right action somehow.

In the search + execute pattern from the `build-mcp-server` skill (Anthropic's mcp-server-dev plugin), the read-only `search_actions` tool does that discovery:

```typescript
server.registerTool(
  "search_actions",
  {
    description: "Find available actions matching an intent. Call this first to discover what's possible. Returns action IDs, descriptions, and parameter schemas.",
    inputSchema: { intent: z.string().describe("What you want to do, in plain English") },
    annotations: { readOnlyHint: true },
  },
  async ({ intent }) => {
    const matches = rankActions(CATALOG, intent).slice(0, 10);
    return { content: [{ type: "text", text: JSON.stringify(matches, null, 2) }] };
  },
);
```

It takes a plain-English `intent` and returns the top 10 matches from `CATALOG`, the action list, each with its ID, description and parameter schema. The description tells the model to call it first. According to the skill, `rankActions` can start as simple keyword matching, so Jonas can begin there and upgrade to embeddings if precision matters.